Midway through an audit, an analyst has a transcript of a coding session with Claude in front of him. He needs to establish who ran the session, when each step happened, and how to cite one particular message in his notes.

The session metadata answers these questions. Every session record that Claude's Compliance API returns for Claude Cowork or Claude Code pairs the session content with metadata, which Anthropic listed on August 11, 2026 as follows:

- the verified user ID and email address
- the organization ID
- session and per-message IDs
- timestamps

The verified user ID and email address identify the person, and the timestamps place the activity in time. Since IDs exist for the session as a whole and for each message, the analyst can refer to either one exactly.